**"Hello? Are you still there?"**

*That's what people say to our voice assistant whenever Claude goes off to look something up with a tool. There's no screen, so we can't show a spinner. What do voice apps do here?*

Have your application speak a short holding phrase at the moment the tool call starts, something like "Let me check that." In a voice product built on Claude, this fills the silence from the application's side, playing the role that a status line naming the current tool plays in a visual interface. It changes how long the pause feels rather than how long the tool takes. Judge it by the time until the user first hears anything, and keep tracking when the actual answer begins and ends.